**Inference hooks at a glance**

Inference hooks were released in beta to Claude Enterprise organizations on August 5, 2026. They hold each governed prompt in claude.ai, Cowork and Claude Code until the organization's AI security server answers with an allow or deny verdict, and inference waits for that answer. Three properties came with the release: requests are signed, failure handling is configurable, and every denial is recorded in the compliance Activity Feed.